The `browser` toolset, used on `/v1/messages`, is what the browser use tool's data handling terms apply to. The browser use tool lets Claude operate webpages in a browser that your application runs. Such requests are eligible for zero data retention (ZDR), with restrictions for Covered Models. They are not HIPAA eligible: HIPAA readiness doesn't cover the tool, although requests that include it aren't blocked.